`claude mcp add-from-claude-desktop` is the Claude Code command that imports MCP servers from a Claude Desktop config file.

```
claude mcp add-from-claude-desktop
```

On WSL, version 2.1.333 (November 30, 2026) changed it in two ways. It began to skip, and report by name, servers with values that look like Windows paths or that use unset variables. It also began to say which config file it imports from.